The owner of the Transport organization is on leave, and a setting for his staff needs fixing today. A colleague who owns the Housing organization offers to help, but she can't find Transport anywhere in her admin portal.

In Claude for Government, organization owners see only their own organization. Tenant administrators have wider reach: they can open any organization's Config page and act on that organization's behalf. The Config page is where product behavior is set, such as session limits, which products members get, and telemetry.

The request should go to a tenant administrator, who opens Transport's Config page and makes the change at the organization level. Changing it there is narrower than editing the tenant Config page, where a value becomes the starting point for every level below the tenant.